Tomás built a Claude Code plugin that drafts release notes. It works well in his daily sessions but scores poorly under test, and he finally notices that it leans on a helper skill he keeps in his personal setup.

`claude plugin eval` (Claude Code v2.1.269 or later), which scores a plugin against test cases, doesn't load personal configuration into a run. His user settings file, hooks, `CLAUDE.md` files, MCP servers, other installed plugins, memory, and skills are all absent.

The fix is to ship the helper skill inside the plugin under test. That holds for any skills, agents, hooks, or MCP servers a case depends on. A case's `scaffold_script`, the setup script that runs with `--scaffold`, is no workaround, because it can supply only files and git state.